Every release of a Python auction-listing writer gets rebuilt three times, once each for development, staging and production, because the Claude API account IDs are written into the code. The team wants one build that moves through all three environments.

Workload Identity Federation (WIF) trades a signed token from your identity provider for a short-lived Anthropic token, and it has a recommended production pattern for this case. Construct the SDK client with no arguments:

```python
from anthropic import Anthropic

client = Anthropic()
```

Ship that same container image everywhere, and inject these variables for each environment:

- `ANTHROPIC_FEDERATION_RULE_ID`
- `ANTHROPIC_ORGANIZATION_ID`
- `ANTHROPIC_SERVICE_ACCOUNT_ID`
- `ANTHROPIC_WORKSPACE_ID`
- `ANTHROPIC_IDENTITY_TOKEN_FILE`

Confirm that `ANTHROPIC_API_KEY` is unset wherever the image runs. It ranks above the federation variables, so a leftover key silently overrides federation.